Re-running tests during a migration's fix loops is reserved for one process, the build daemon, while the agents that fix failures work read-only from the failure evidence. The reasoning matches the reasoning that keeps the compiler out of the translation loop. In the Claude Code Migration Kit, this arrangement governs Step 6 and is enforced by the test deny rules in the `settings.json` template.